For a user editing an existing shared document, the doc-coauthoring skill in Anthropic's anthropics/skills repository tells Claude to read the document's current state through the appropriate integration and check for images without alt-text (a written description of an image). If it finds any, Claude explains the skill's reasoning: when others use Claude to understand the doc, Claude won't be able to see those images. Claude asks whether the user wants alt-text generated and, if so, requests that each image be pasted into the chat.